**Q: How does Claude still know what a web page said three messages after it searched? And is there any freshness info on the results?**

The continuity comes from `encrypted_content`, a field on each `web_search_result` that the Claude API's web search tool returns. When you pass it back in later requests, the API decrypts it and restores those search results in Claude's context. It has to come back unmodified, or the request fails with a 400 validation error.

For freshness, use `page_age`, which says when the site was last updated. The remaining fields are the source page's `url` and `title`:

```json
{
  "type": "web_search_result",
  "url": "https://en.wikipedia.org/wiki/Claude_Shannon",
  "title": "Claude Shannon - Wikipedia",
  "encrypted_content": "EqgfCioIARgBIiQ3YTAwMjY1Mi1mZjM5LTQ1NGUtODgxNC1kNjNjNTk1ZWI3Y...",
  "page_age": "April 30, 2025"
}
```